In a second-hand bookshop's stock assistant, the `find_book` tool limits shelf codes with a regular expression in the schema's `pattern` keyword. A developer mistyped a shelf code in one sample call, sent a test request, got no error and concluded that every sample was fine.

A successful request does not prove that. Sample calls live in a tool's `input_examples` field, which shows Claude how to call the tool, and each should match the tool's `input_schema`. The Claude API usually returns a 400 for an invalid example, but not always. A schema that uses `pattern` is one case where the check may not run.

The developer should therefore validate every entry in `input_examples` against `input_schema` in the shop's own code, and should not rely on the 400 as the test.